**List Bundle Domains (Claude Tag)**

List Bundle Domains is a beta organization endpoint of the Claude API for Claude Tag. It returns the hosts that one Bundle allows or blocks, where each allow or block entry is a Bundle Domain. The results are ordered by `created_at`, with the newest first. The Bundle is named in the path by its `bundle_id`:

```
GET /v1/organizations/claude_tag/bundles/{bundle_id}/domains
```